**Q: If our `UserPromptSubmit` hook blocks a prompt in Claude Desktop on 3P, nothing from that prompt ever leaves for our inference provider. Correct?**

Not for the first message of a session. A `UserPromptSubmit` hook that blocks a prompt stops that turn and shows the hook's reason to the user. However, Claude Desktop sends each session's first message in a separate request to generate the session's title. That title request has no tools and doesn't pass through hooks, so a blocked first message still reaches your inference provider. Plan around this: the hook stops Claude's turn, but it can't keep a session's opening message from being sent for title generation.